Getting a finished Canva Doc takes a second step, because `generate-design` (called with design type `doc`, verbatim on, and the whole content as the query) yields only candidates. The design id and link come from passing the first candidate to `create-design-from-candidate`, unless the connector provides `create-design`, which stands in for both calls. A missing Canva connection is reported and the house-style HTML page is delivered instead. Anthropic's small-business plugin follows this path under its `canva` output preference.